**I've used a few document integrations before. With LawY in Claude, I take it I can file new documents and tidy up a matter's folders too, correct?**

Correct. The LawY MCP server, offered through the LawY plugin in the Claude marketplace, has five tools for adding, changing and organizing documents in your LawY legal matters. New material comes in through `add_document` and `request_document_upload`. A document already in a matter is changed with `update_existing_document`. For organizing, `create_folder` makes a folder and `move_document` moves a document. These five sit among the server's 11 tools, and the other six list, search and read what is in your matters.